Explaining a financial variance means breaking it into the drivers behind it, describing them in narrative form, and laying out the movement as a waterfall analysis. For that kind of request in Claude Cowork, the Finance plugin includes a dedicated skill among its close-week set, and the command for it is `/variance-analysis`.